**Q: I assumed `await $.prompt.submit(...)` in a Claude Code mod returns as soon as the prompt is queued. Is it fine to await it anywhere?**

No, that assumption is wrong. In the Claude Code mods API, `$.prompt.submit({ text })` first waits for the session to become idle, then starts a new turn, and its promise resolves only when that new turn starts.

That timing is why you shouldn't `await` it in a handler that runs while Claude is working: the call is waiting for an idle session, and the session is busy. In such a handler, make the call without `await` and carry on:

```javascript
// Not awaited: the promise resolves when the new turn starts
$.prompt.submit({ text: 'The build finished. Review the output.' })
return next(e)
```